Dmitri, a telecom engineer at a logistics company, has code that edits handsets, and now he must move one handset onto a different saved setup. He is unsure whether his existing edit call is the one to use. The Zoom Phone API lists two separate operations here, with different paths and different HTTP methods.

```
PUT   /phone/devices/{deviceId}/provision_templates
PATCH /phone/devices/{deviceId}
```

The PUT operation, `updateProvisionTemplateToDevice`, updates the provision template of a device, which is Dmitri's task. The PATCH operation, `updateADevice`, updates the device itself. Both take the `deviceId` in the path and both sit under the Phone Devices tag in the Zoom Phone reference of the Zoom plugin in Anthropic's knowledge-work-plugins repository. Because scope names are defined per operation, he checks Zoom's API Hub page for the PUT call's exact scopes before adding it.